A tester at a real estate firm opens the company's virtual tour page. The video never starts, and the browser console complains that the video library's name isn't defined.

The page loads the Zoom Video SDK for web, and the message reads "ZoomVideo is not defined" or "WebVideoSDK is not defined". According to the Video SDK troubleshooting guide in the partner-built Zoom plugin for Claude (anthropics/knowledge-work-plugins), either error means the SDK global is not available. The guide lists two causes.

First, a network or an ad blocker may be blocking the `source.zoom.us` CDN, which serves the SDK script. Second, an ES module may be loading before the SDK script does.

For the blocked CDN, the guide suggests a self-hosted fallback copy, only if permitted and kept in version sync. For the load order, it suggests waiting until `WebVideoSDK` is defined.